**Structured outputs in place of a forced tool call**

Structured outputs is the Claude API feature for getting Claude's response itself in a fixed JSON shape. It is the replacement when a forced tool call was being used for that purpose and the model doesn't support forcing. Such models return a 400 `invalid_request_error` for `tool_choice: {"type": "any"}` and `tool_choice: {"type": "tool", "name": "..."}`. Use `tool_choice` `auto`, the default, and let structured outputs define the shape of the answer.